A type mismatch in a Claude API response is rare, and with default settings the Anthropic C# SDK stays silent about it at first. Nothing is thrown on receipt. The error, `AnthropicInvalidDataException`, appears only at the line that directly reads the mismatched property. To examine the whole response as soon as it comes back, call its `Validate` method, as in this example where `parameters` is a `MessageCreateParams` instance:

```csharp
var message = await client.Messages.Create(parameters);
message.Validate(); // checks the complete response upfront
```